A revenue operations manager has been asked to approve a new tool for her sales team. Before she agrees, she wants to know the order of events between a rep typing a request and prospects landing in an Apollo.io campaign.

The tool is the `sequence-load` skill in the partner-built Apollo plugin for Claude Code and Cowork. It runs in eight steps:

1. Parse the input.
2. Find the sequence, which is the outreach campaign the leads will join.
3. Get the email account to send from.
4. Find matching people.
5. Enrich the leads and create contacts.
6. Add the contacts to the sequence.
7. Confirm enrollment.
8. Offer next actions.

The order matters to her review. The sequence and sending account are settled before the search for people, and step 4 ends with a request for confirmation, so enrichment and enrollment come only after the rep approves the candidates.